**Worked example: reading a set of Claude Science changes**

An admin reviews entries from the `updates` arrays of `ClaudeOrganizationSettingsUpdated` activities, returned by the Compliance API at `GET /v1/compliance/activities`. The workspace name is a placeholder.

```json
[
  {"type": "claude_science_modal_enabled",
   "previous_value": false, "current_value": true},
  {"type": "claude_science_modal_workspace_allowlist_changed",
   "previous_value": [], "current_value": ["genomics-lab"]},
  {"type": "claude_science_ssh_hosts_enabled",
   "previous_value": true, "current_value": false},
  {"type": "claude_science_scientific_model_endpoints_enabled",
   "previous_value": false, "current_value": true},
  {"type": "claude_science_managed_network_allowlist_enabled",
   "previous_value": false, "current_value": true}
]
```

The first entry covers the setting that lets members connect Modal cloud compute in the standalone Claude Science desktop app. It went from off to on.

Next comes the Modal workspace allowlist. The earlier `[]` meant that any workspace was allowed, which is also what null would have meant. After the change, `genomics-lab` is the only workspace on the list of those that members can connect to, so this edit narrowed access even though the array grew.

Entry three shows the Claude Science SSH hosts setting being switched off, and entry four shows the app's scientific model endpoints setting being switched on.

In the last entry, the organization took over management of the app's network allowlist. Before it, each member managed their own.

Four of these five types (all except the workspace allowlist) use values that are boolean or null, so code that reads them has to accept null as well as `true` and `false`.